`draining` in the Admin API, shown as **Draining** in the Claude Console, marks an Amazon S3 bucket that a workspace once used as customer-owned storage for Enterprise Frontier Safeguards (EFS, in beta) and that no workspace uses now. The status has no expiry. You end it either by deleting the storage destination or by selecting the bucket for a workspace again. On Claude Platform on AWS, a destination that a workspace has used can't be deleted, so the bucket goes on showing **Draining**. On that platform, plan to keep both the bucket and Anthropic's access.